Skiers ask a snow report agent about resort after resort, and each answer involves a few small lookups. The developer had the Claude API remove old lookups from the conversation, and now sees prompt cache write charges that seem large for the little text being removed.

This follows from how tool result clearing works. The strategy, `clear_tool_uses_20250919`, belongs to context editing (beta header `context-management-2025-06-27`). Every time it clears content, the cached prompt prefix is invalidated and cache write costs apply. Later requests can then reuse the newly cached prefix. A clearing is therefore only worth it when it removes a substantial number of tokens.

The `clear_at_least` option sets a minimum number of tokens to clear each time. Passed to `client.beta.messages.create(...)` in Python:

```python
betas=["context-management-2025-06-27"],
context_management={
    "edits": [
        {
            "type": "clear_tool_uses_20250919",
            "clear_at_least": {"type": "input_tokens", "value": 5000},
        }
    ]
},
```